**Q: Which web fetch type string belongs in an Azure-hosted Microsoft Foundry deployment?**

Use `web_fetch_20250910`. On Microsoft Foundry, deployments hosted on Azure support only that version of Claude's web fetch tool. The entry in the `tools` array looks like this in Python:

```python
tools=[{"type": "web_fetch_20250910", "name": "web_fetch"}]
```

This is the basic fetch version, and it is the only one without dynamic filtering, the feature where Claude writes and runs code to filter fetched content before it reaches the context window. Response inclusion and cache bypass are also unavailable on Azure-hosted deployments.

The limit depends on where the deployment is hosted. Foundry deployments hosted on Anthropic support all web fetch versions.